Keel's plugin for Claude, used to build and backtest strategies for Hyperliquid crypto perpetual futures, lists four strategy tools and three component tools in the Claude marketplace:

```
keel_strategy_compose
keel_strategy_diff
keel_strategy_fork
keel_strategy_get

keel_components_search
keel_components_detail_batch
keel_components_compose_help
```

According to the listing, a user describes a strategy and Claude builds it from Keel's strategy components, then backtests it and explains the results.